Monthly chargebacks at a subtitle-translation company come from a script that groups Claude spending by workspace ID. A slice of the cost keeps arriving with an empty ID, and the analyst has been dropping those rows as bad data.

The rows are real usage from the default workspace, the one that every Claude Platform organization has. How it is labeled depends on which reporting API the script calls:

| API | How the default workspace appears |
| --- | --- |
| Usage and Cost Analytics API | Under its `wrkspc_` ID |
| Legacy Usage and Cost API | `null` in `workspace_id` |

The script reads the legacy reports, so it should treat a `null` `workspace_id` as the default workspace and keep those rows. With the Usage and Cost Analytics API, the default workspace's usage and cost are reported under its actual ID, and the special case is unnecessary.